Ines inherited a blog post from a departing colleague at a content agency. It includes a glowing quote with no name attached, and two paragraphs read suspiciously like an article she saw elsewhere.

The legal flags in the `brand-review` skill of Anthropic's Marketing plugin define both problems. Testimonial issues are quotes or endorsements without attribution or disclosure. Copyright concerns are content that appears to be closely paraphrased from other sources. A related flag, regulatory language, covers content that may need compliance review, with financial services and healthcare given as examples. The skill tells Claude to check all of these whether or not brand guidelines are configured. By running `/brand-review` on the post, Ines puts the nameless quote and the familiar paragraphs through the testimonial and copyright checks.